# Which Claude Code version brought the Mythos-class model

Users who wanted Anthropic's Mythos-class model for general use in Claude Code were told on June 9, 2026 to update to version 2.1.170. At that date Anthropic stated that the model, made safe for general use, surpassed in capability every model it had previously made generally available. Its name is Claude Fable 5. The installed version can be confirmed with:

```
claude --version
```